# Troubleshooting: a custom /ship or /steward in Claude Code doesn't load

**Symptom.** You wrote your own skill or command, and Claude Code prints a message about it instead of loading it.

**Cause.** Claude Code has two built-in commands for pull requests. `/ship` opens a pull request or merge request and keeps working on it from your session, which is called a watch. `/steward` starts a watch on a pull request that's already open. These commands reserve names such as `ship`, `ship-local`, and `steward`, and a custom skill or command with one of those names clashes with them.

**Find your message.**

| Message | Meaning and fix |
| :- | :- |
| `to use your /ship, turn ship-local off in skillOverrides`, or any other line starting `to use your /ship` or `to use your /steward` | Your skill or command didn't load. Either keep the name and turn off the built-in command, or rename yours and restart Claude Code. |
| `Not loaded: your /ship`, `Not loaded: a custom /ship`, or `Not loaded: custom /ship, /steward` | These come from versions before v2.1.346. Give the custom skill or command a new name, then restart Claude Code. |
| `Nothing started. A custom /ship isn't loaded`, or the `/steward` equivalent | Typing the same line a second time runs the built-in command. Running the custom one takes a rename and a restart. |

**Before you type the line again.** After `Nothing started`, decide which command you meant. Repeating the line starts Claude Code's own `/ship` or `/steward`, and your custom version stays unloaded.